# Code review: a shell script that rotates session tokens

A teammate submitted this bash snippet, which calls the Claude API's Update Session Resource endpoint in the Managed Agents beta. It is meant to run once for every resource in an agent session.

```bash
curl https://api.anthropic.com/v1/sessions/$SESSION_ID/resources/$RESOURCE_ID \
    -H "Authorization: Bearer $ANTHROPIC_API_KEY" \
    -d "{\"authorization_token\": \"$NEW_TOKEN\"}"
```

**The path is correct.** Both path parameters are filled in: `session_id` for the session and `resource_id` for the resource within it. Each is a string.

**The scope is too wide.** This endpoint rotates a resource's authorization token, and at present only resources of type `github_repository` support that. Run the snippet for repository resources and skip the others.

**The token is not checked.** `authorization_token` is the sole body parameter and it is required, with a minimum length of 1 and a maximum of 4096 characters. If `NEW_TOKEN` is unset, the script sends an empty string, which is below the minimum. Validate the length first.

**The headers differ from the reference requests.** The endpoint marks `anthropic-version` (a string), `anthropic-beta` (an array of AnthropicBeta values) and `anthropic-workspace-id` (a string) as optional. Even so, Anthropic's example calls send the version, the beta value and a JSON content type, and this script should match them.

The revised version:

```bash
if [ ${#NEW_TOKEN} -lt 1 ] || [ ${#NEW_TOKEN} -gt 4096 ]; then
  echo "token must be 1 to 4096 characters" >&2
  exit 1
fi

curl https://api.anthropic.com/v1/sessions/$SESSION_ID/resources/$RESOURCE_ID \
    -H 'Content-Type: application/json' \
    -H 'anthropic-version: 2026-10-21' \
    -H 'anthropic-beta: managed-agents-2026-04-01' \
    -H "Authorization: Bearer $ANTHROPIC_API_KEY" \
    -d "{\"authorization_token\": \"$NEW_TOKEN\"}"
```